A product security manager who governs her company's stack in Snyk is asked three things about Claude Enterprise: which models are in the environment, which MCP servers are approved, and what permissions individual tools have. Her answers come from scattered notes.

Snyk's integration with the Claude Compliance API puts them in one place. It gives security and compliance teams a complete inventory of their Claude Enterprise environment, including models, approved MCP servers, and tool-level permissions, inside the platform they already use to govern everything else.

The Compliance API is what lets security platforms monitor Claude. She asks the organization's Primary Owner to turn it on under Organization settings > API, as Owners see that page without the toggle. An access key is created with "+Create key" under Keys, and the Snyk setup guide walks through the connection.